**Q: Grouped rows have no single user. What does `last_activity_date` mean there?**

It becomes a group-level value. When you call the Claude API's List User Activity endpoint (`GET /v1/organizations/analytics/users`, available on a Claude Enterprise plan) with `group_by[]=rbac_group_id`, the one grouping it supports, members are aggregated per RBAC group. On those rows, `last_activity_date` is the latest UTC day within the window on which any member of the group was active, so one active person is enough to set it. In single-day mode, where you pass `date`, the grouped value is just that requested date. Organizations without last-activity reporting enabled don't get the field in the response at all.